The dreams feature has research preview status and works with select models only. On the Claude API it is provided through the Managed Agents API. A dream takes an existing memory store and transcripts from past agent sessions, then produces a separate output store with duplicates merged, stale entries replaced and new insights surfaced. Developers who want to try it can request access at https://claude.com/form/claude-managed-agents, and they should confirm that their intended Claude model is among the supported ones.